During a cleanup of anthropics/anthropic-sdk-rust, an engineer finds a tag that a helper sends along with its requests. The spelling looks awkward to her, and she would like to give it a nicer name.

The tag is a value of the `x-stainless-helper` header, and the shared rules of the Claude SDKs in the repository's CLAUDE.md say not to rename one. Those values are shared with the other SDKs, and telemetry matches on them.

The same rules describe how the header is built. Two headers hold a list, `anthropic-beta` and `x-stainless-helper`, and both are comma-joined. `x-stainless-helper` is merged through the existing helper. The engineer leaves the value as it is spelled, and wherever her code adds to that header she calls the existing helper to do the merge.